Lena, a freelance developer, has built a Model Context Protocol (MCP) server for a logistics company. The client's project manager says, "Just list it for us in the central catalog," and Lena wonders who is actually agreeing to the rules if she does.

The Entity Use clause in the Official MCP Registry Terms of Service answers this. Anyone who accesses or uses the official MCP Registry (currently in preview) on behalf of an entity represents and warrants that they have authority to bind that entity to the terms. Accepting the terms is then done on the entity's behalf, and every "you" in the terms refers to that entity.

Before acting for the logistics company, Lena needs to be sure that she really holds the authority to bind it, because that is what she would be warranting.